Before every apply, a developer at a radio station messages the morning show's producer, copies her latest wording for Claude from the Slack channel's settings and pastes it into the Terraform file. If he forgets, her edits are reverted.

Terraform's `ignore_changes` ends the copying. To keep changes made in claude.ai or Slack to one Claude Tag setting, he lists it in the `lifecycle` block of the `anthropic_beta_claude_tag_slack_channel` resource:

```hcl
lifecycle {
  ignore_changes = [settings.instructions]
}
```

Her instructions then survive later applies, while outside changes to `enabled`, `model`, `environment_id` and `guest_policy` are still reverted.

The exception is the first apply. `ignore_changes` has no effect there, and a setting that's left out is still cleared. For a channel that is already set up, importing it first lets him see and keep the stored values. The Claude Tag API is in beta, for Claude Enterprise organizations only.